`anthropic-ratelimit-*` is the prefix of a family of headers in Claude API responses. The family splits into four groups: `requests`, `tokens`, `input-tokens` and `output-tokens`. Every group has the same three suffixes, `-limit`, `-remaining` and `-reset`, so a full name reads like `anthropic-ratelimit-output-tokens-remaining`. Taken together, the headers show the rate limit being enforced, the current usage against it, and the time when the limit resets.